**Q: I assumed `otlpContentCapture` would put the search query and the returned emails into the `builtin_m365_call` records. Which value does that?**

No value does. `builtin_m365_call` is the audit event that Claude Desktop on 3P sends to your OTLP collector for each approved tool call to the local Microsoft 365 connector. It leaves out the tool's arguments and the text of its result, regardless of how `otlpContentCapture` is set.

What you do get is the tool's name, in the `m365_tool` attribute. A mail search, for example, shows up as `outlook_email_search`. The record tells you which user ran that tool, but not what was searched for or what came back.